Text, image and PDF are the three file types that a view result from text editor code execution can declare in the Claude Messages API, through the `file_type` values `text`, `image` and `pdf`. A `content` string is required alongside `file_type`. The line numbers and counts in `start_line`, `num_lines` and `total_lines` can be left out. This object has the type `text_editor_code_execution_view_result`.

```json
{
  "type": "text_editor_code_execution_view_result",
  "file_type": "text",
  "content": "hello"
}
```